A law student may want to create a fresh study plan, revise an existing one, check where things stand, or force cram mode. Each need has its own flag in Anthropic's claude-for-legal law-student plugin: `--build` for the fresh plan, which is the default when no plan exists yet, then `--update`, `--status` and `--cram` for the other three. These are the four modes of the `/law-student:study-plan` skill.

```
/law-student:study-plan --build
/law-student:study-plan --update
/law-student:study-plan --status
/law-student:study-plan --cram
```